# Security Briefing: The Threat Model of Agent Approval Check

**Subject.** Agent Approval Check is an action in anthropics/claude-code-action that requires N human approvals on pull requests containing commits by Claude, Claude Code or another configured bot, and leaves other PRs alone. Its README describes it as the gate Anthropic itself applies internally to every agent-authored PR. Four properties make up its threat model.

**The PR cannot edit its own check.** The `pull_request_target` and `issue_comment` events run the workflow file from the base or default branch. The `pull_request_review` event runs from the merge ref, so the example workflow leaves it out. This protection has a precondition: anyone able to push workflow changes to the default branch can spoof any required status check, this one included, so `.github/workflows/` should be protected through branch protection or CODEOWNERS.

**Errors keep the PR blocked.** The action fails closed. An unhandled error produces a non-zero exit, and the required status remains non-success. When a PR has more than 100 commits, the complete list can't be verified, and the PR is handled as agent-authored.

**One approval set cannot unlock two PRs.** GitHub attaches commit statuses to a SHA and not to a PR, so a green status on one PR would also unblock another with the same head. The sibling-PR guard addresses this in two ways. No status is posted on a PR whose base is outside `protected_bases`, which defaults to the default branch, and `success` is withheld while another open PR to a protected base shares the head commit.

**PR code is never checked out.** The action reads PR metadata through the GitHub API and does not check out the PR's branch. The README concludes that the usual code-execution risk of `pull_request_target` does not apply.